To keep things simple, the developer of a shipping-paperwork agent points the browser's downloads and its attachments at one shared folder. Labels come down from a carrier's site, forms go up to a broker's site, and a single directory seems tidy.

Claude's browser use tool (`browser_toolset_20260801`) calls for two directories here. Its optional `file_upload` member, the default-off operation that sets files on an `<input type="file">` element, should be limited to a dedicated, allowlisted upload directory holding only files meant for the task. The browser's download directory must not serve as that directory.

Pages can cause the browser to download files. If the folders are the same, every file a page causes the browser to download becomes uploadable. The fix is to give uploads their own directory, apart from downloads, and have the application's path check accept only that one.